Priya is writing a backend service that stores every reply from Claude in a database, and she wants to know the outer shape of a reply before she designs the table. The endpoint she calls is the Claude Messages API, `POST /v1/messages`, which takes a list of input messages and returns the next message in the conversation.

Anthropic's example of a successful (HTTP 200) response is one JSON object marked `"type": "message"` and `"role": "assistant"`. It has eleven top-level fields: `id`, `container`, `content`, `diagnostics`, `model`, `role`, `stop_details`, `stop_reason`, `stop_sequence`, `type` and `usage`. The `id` begins with `msg_`, as in `msg_013Zva2CMHLNnXjNJJKqJ2EF`, and the example's `model` is `claude-opus-5-5`.

Priya can plan her columns from that list. In the example, `container` and `usage` are nested objects and `content` is an array, so those three need more than a plain text column.